**Controls with nothing to compare in Security posture results**

Absence from the Compliance API's Security posture endpoint response is no evidence that a control passed. If you hold an attestation activity for such a control, report it as not in the response and avoid `passed`, following set-aside rule S3 of the daily comparison with stored events. Three `status` values also take an entry out of the comparison: `not_applicable`, `descriptive`, and `not_evaluated`, the last of which keeps the run from counting for that control. That skip is rule S4.